Code with Claude London: Extended, dated 20 May 2026, listed several Anthropic-led workshops on its schedule. They included "How we Claude Code" with Arnaud Doko, "Ship your first Managed Agent" with Isabella He, "Agents that remember" with Kevin Chen, and "Agent Battle: Mine the most diamonds in 45 minutes" with Ben Lehrburger. All four speakers were from Anthropic.